Two tools, `web_fetch` for reading pages and `web_search` for searching the web, give agents on a self-hosted Claude Managed Agents server their web access. Both work through the inference provider that the server uses. Neither is active by default on a self-hosted server, so an operator has to turn them on before agents can use them.